Multi-window experiences on Meta Horizon OS can be built with the MetaVrx Layout SDK in Jetpack Compose or React Native. For a coding agent doing this work, the Meta VR plugin in the Claude marketplace includes a skill whose topics include selecting a framework, setup, anchoring, semantic offsets and window promotion. The skill's identifier is `hz-metavrx-layout-sdk`.